In a fleet maintenance app, every vehicle record is built by combining a shared base definition with extra truck fields. The developer sends this combined schema to Claude and gets a 400 error:

```json
{ "allOf": [ { "$ref": "#/$defs/vehicle" }, { "type": "object" } ] }
```

Claude structured outputs do support `allOf`, the JSON Schema keyword for merging schemas, with two exceptions. The first is schemas that conflict, for example by declaring different `type` values. The second is an `allOf` holding two or more schemas when one of them directly contains `$ref`, `anyOf` or `allOf`.

The snippet above hits the second exception: it has two schemas and the first directly contains `$ref`. One way out is to write the vehicle fields and truck fields together in a single object's `properties`, with `additionalProperties` set to `false`. Strict tools follow the same rule.